**Q: Revolut X plugin for Claude: anything in there for keys, setup, auth?**

Yes. Six of the tools in the Revolut X plugin, made by Revolut LTD. and listed in the Claude marketplace, relate to getting set up and authenticated:

- `get_instructions`
- `get_trading_setup`
- `generate_keypair`
- `configure_api_key`
- `get_cli_install_command`
- `check_auth_status`

Going by their names, `generate_keypair` and `configure_api_key` deal with keys, `check_auth_status` reports on authentication, and `get_cli_install_command` concerns installing a command-line tool, while `get_instructions` and `get_trading_setup` return instructions and trading setup information. They sit alongside the plugin's other tools for balances, orders, market data and backtesting, all of which you reach by talking to Claude in natural language.